A theater-lighting vendor already operates its own Kubernetes cluster and wants its cue-programming agent to run there too. The lead developer spent a morning searching for a way to switch this on alone and has started sketching a home-made agent server as a fallback.

The product that fits is self-hosted Claude Managed Agents, which is deployed on Kubernetes or Docker Compose. It requires access, and the way to request that access is to contact the Anthropic account team.

One check comes first. If the developer belongs to a Claude Console organization that already has access, the route is shorter: sign in to the Claude Console at https://platform.claude.com, switch to that organization, and reload the documentation page. If none of the vendor's organizations has access, the next action is a message to the account team.